Kofi submitted his eval cases to Claude in bulk before lunch. Now he needs the answers in a dictionary that his scoring script can read, without treating an unanswered request as a real reply.

The Batch API in the Python SDK handles this in two stages. First he retrieves the batch and prints `request_counts`, which counts how many requests ended each way. Then he loops over the results and keeps only those whose type is `"succeeded"`:

```python
batch = client.messages.batches.retrieve(batch.id)
print(batch.request_counts)

answers = {}
for result in client.messages.batches.results(batch.id):
    if result.result.type == "succeeded":
        answers[result.custom_id] = result.result.message
```

The dictionary is keyed by `custom_id`, the unique label he gave each request, because results can arrive in any order. The type check matters because a batch not done within 24 hours expires, and an expired request has no answer.